An answer from the Claude Messages API that is grounded in developer-supplied `search_result` blocks arrives in pieces, as a sequence of `text` blocks. Some pieces only join the answer together, like the lead-in below, and may have no attribution field, so rendering code should allow for its absence.

```json
{"type": "text", "text": "Here's what I found about Acme Dashboard:\n\n**What it does:** "}
```

Pieces that use a search result carry its `source` and `title` inside `search_result_location` objects, which are listed in the block's `citations` array.